# Interrupting a Managed Agents session that has workflow runs open

In Claude Managed Agents (beta, header `managed-agents-2026-04-01`), an agent can write a workflow, which is a program that runs many agents and combines their results. One execution of it is a workflow run. The server executes the run in the background, in session threads separate from the primary thread where the session's own agent works.

That separation limits what an interrupt reaches. A `user.interrupt` event sent without a `session_thread_id`, or with the primary thread's ID, stops the agent's current turn. No run ends because of it. The open runs might pause or might keep running, and their events might not reveal which happened.

A pause does not stop a run's clock. The run's lifetime continues to pass, so a run can end with `timeout_error` while it is paused, and reaching the end of its lifetime is the only way a paused run ends by itself. Any run that ends after the interrupt still emits `workflow_run.status_ended`.

Tool calls can survive the interrupt too. A call from one of the run's threads might still be waiting on your client, and each one needs an answer. Cancellation takes one of two forms:

- For a call that asks for confirmation, deny it.
- For a custom tool call that is already allowed, send a result with `is_error` set to `true` and text in `content` explaining the reason.

These answers come before any new instruction to the agent. While the session is `idle` with the stop reason `requires_action`, a `user.message` is rejected with a 400. The exception is a session with async tools, which can accept a message while calls are open.